**`has an invalid MCP url` and the `headersHelper` error in Claude Code plugins**

`has an invalid MCP url` and `headersHelper for MCP server '<server>' references ${user_config.*}` are two errors that can follow `Invalid MCP server config for "<server>"` in the **Errors** tab of Claude Code's `/plugin` panel. Both mean the plugin's own configuration is at fault. If you maintain the plugin, fix the `url` or `headersHelper` in its MCP configuration. If the plugin isn't yours, report the problem to its author.